**We forward Anthropic's failure emails to our pager. Good enough as monitoring?**

*Setup: Enterprise Frontier Safeguards (EFS) beta with our own Amazon S3 bucket.*

Not as your main signal. Don't wait for an email about a failure, and don't lean on the bucket's status alone either. If a daily check is inconclusive, the status stays unchanged even when the bucket has stopped working.

Alert on the bucket's contents instead. While you send requests, new objects should appear under `slab/` or `safeguards-data/slab/`, and a lack of them is what should page someone.

One situation reads differently: if you selected the storage destination for a workspace within the last few hours and nothing has arrived under those prefixes yet, the change might not have taken effect.